**Was fast mode generally available everywhere once Claude Opus 4.8 shipped? Our team uses Microsoft Foundry for the backend and Claude Code day to day.**

No on both counts. Fast mode, the option for faster output token generation, reached Claude Opus 4.8 on May 28, 2026 as a research preview, and it was offered on the Claude API only. Your Microsoft Foundry backend could run Claude Opus 4.8 itself, but fast mode for that model was not part of that release there.

Claude Code had its own change the same day: users on the Max plan began defaulting to fast mode on Claude Opus 4.8. That default was announced for Max plan users specifically.